**`ok: true` from a Claude Code prompt hook**

`ok` is the decision field in the JSON that a model returns when it evaluates a Claude Code prompt hook (`type: "prompt"`). A value of `true` tells Claude Code to handle the action just as it would if the hook were not there. It does not skip permission checks: permission prompts still apply to the action after the hook has passed it.

```json
{"ok": true}
```